A chief financial officer expects her board to ask what happens to the company's valuation if interest rates, sales or margins turn out differently. She wants the answers visible in the workbook.

The dcf-model skill, part of the model-builder plugin in Anthropic's anthropics/financial-services GitHub repository, tells Claude to build three sensitivity tables at the bottom of the DCF (discounted cash flow) sheet. Each shows how valuation changes under different assumptions:

1. **WACC vs Terminal Growth** shows enterprise value sensitivity to the discount rate and perpetuity growth. WACC is the weighted average cost of capital.
2. **Revenue Growth vs EBIT Margin** shows the impact of top-line growth and operating leverage. EBIT is earnings before interest and taxes.
3. **Beta vs Risk-Free Rate** shows sensitivity to the components of the cost of equity.

Questions on sales and margins go to the second table, and questions on rates go to the first and third.